The tenant Organizations page in Claude for Government lets a tenant administrator list, open and add organizations, the workspaces within an agency's deployment, but it offers no way to delete one. An organization that is no longer needed is deactivated instead, and the administrator arranges that by contacting Anthropic. Users still in the organization are deactivated along with it and cannot sign in.